**Q: I run a small company. Why should I care that large enterprises feel good about AI agents?**

The 2026 State of AI Agents Report on claude.com gives two reasons. First, it treats enterprise optimism as a significant signal because larger organizations typically move more cautiously: they have longer evaluation cycles, stricter governance requirements and higher bars for proof of value. When such organizations express strong confidence, the report argues, it suggests they are seeing results at scale and not just in pilots. Second, enterprise bullishness tends to influence the broader market. According to the report, enterprise adoption drives vendors to invest in security, compliance and integration capabilities, and those capabilities eventually benefit organizations of all sizes, including smaller ones.